Which API does a developer call to give a Claude agent a cloud sandbox, and which models does it cover? Support is listed as all models, and that listing holds for three platforms: Claude Models on Google Cloud (Anthropic managed), Claude Platform on AWS, and the Claude API. The interface is still in beta on each of them. It is the Managed Agents API, where sandboxes are configured as `type: cloud` environments.